# Reference card: what six `litigation-legal` agents produce

The `litigation-legal` plugin belongs to Anthropic's Claude for Legal repository, whose contents can be installed as a Claude Cowork or Claude Code plugin or deployed through the Claude Managed Agents API. This card lists six of its agents by work product.

| Work product | Agent | How it runs |
|---|---|---|
| matter.md, history.md and a log entry | Matter Intake | `/litigation-legal:matter-intake` |
| Claim chart | Claim Chart Builder | `/litigation-legal:claim-chart` |
| Chronology | Chronology Builder | `/litigation-legal:chronology` |
| Deposition outline | Deposition Prep | `/litigation-legal:deposition-prep` |
| Brief section | Brief Section Drafter | `/litigation-legal:brief-section-drafter` |
| Monitoring of court dockets | Docket Watcher | scheduled agent |

Matter Intake exists to make intake uniform for a new matter. It writes the two Markdown files and appends to the log.

A chart from the Claim Chart Builder proceeds element by element, and its subject may be a patent or a civil cause of action. The Chronology Builder works from declared sources and uploads, and it can update an existing chronology as well as build one.

Case theory links two of the drafting agents. The outline from Deposition Prep is tied to it and includes documents and impeachment, while the Brief Section Drafter keeps its section consistent with it and writes in house style.

Docket Watcher is the only scheduled agent among these six, and it watches for filings and deadlines. Anthropic states that each output is a draft for attorney review and is neither legal advice nor a legal conclusion.